# Scenario: three eval harnesses, one hillclimb renderer

A company has three internal harnesses for evaluating prompts, and each writes `results.jsonl` in its own style. All three want reports from hillclimb eval reporting, part of the Claude API skill's eval tooling. There, an adapter reads a run directory in whatever layout it has, a renderer produces `report.html`, and `state.json` (schema v2) is their sole point of contact.

| Harness | Case id key | `metrics` in `_state.json`? |
|---|---|---|
| Support bot | `prompt_id` | yes |
| Search agent | `case_id` | no |
| Summarizer | `id` | no |

The built-in `adapter.load()` accepts all three id spellings. For the search agent and the summarizer, it infers metrics from the union of the `grade` keys: if some grades contain `relevant` and others contain `cited`, both become metrics. This works because the v2 schema fixes what the adapter produces, not the exact form of its on-disk input.

The search team also wants its own runtime columns. The optional `perf_fields` array selects them, and the built-in adapter passes it through from `.claude/hillclimb/<flow>/_state.json`:

```json
{
  "perf_fields": [
    { "id": "web_searches" },
    { "id": "latency_s", "unit": "s" }
  ]
}
```

The other two teams omit `perf_fields` and get the default set: `cost_usd`, `in_tokens`, `out_tokens`, `web_searches`, `tool_calls` and `latency_s`.

A written grading rubric is a separate matter. It goes in the optional top-level `metrics_md` string of `state.json`, as free-text markdown.